Priya runs infrastructure for a ticketing company. Her team found the last two outages because a person noticed them, while another alarm rings every day and never means anything. She wants evidence about which alerts to add, tighten or drop.

In Phase 1 (Mine) of the `oncall-setup` skill in Anthropic's oncall-kit repository, Claude drafts an alert-coverage report from past incidents. It looks for three signatures:

- **Coverage gaps:** a human noticed the incident and no alert fired. Claude proposes a new rule, for example "would have caught INC-311, INC-322".
- **Late alerts:** the alert fired long after observable onset. Claude proposes a tightened threshold or window and attaches the onset evidence.
- **Noise:** a rule fired repeatedly with no incident. Claude proposes retiring it or raising its threshold.

Every item carries provenance. The proposals are drafts for humans to review at the phase's gate, and none is installed in this phase.